**Q: Before I connect Typefully to Claude, I want to check something. My understanding is that Claude won't instantly publish a post without my say-so. Is that true?**

Yes, that matches what the Typefully listing on Claude's marketplace says: "Nothing goes live immediately unless you explicitly confirm it." The listing also describes what happens to a draft in the meantime. Every draft lands in Typefully, the social media scheduler, with "a realistic preview of exactly how it will look live," ready for you to review, polish, and publish. Publishing right away is one of the things you can ask Claude to do, but by the listing's account it depends on your explicit confirmation.